Three tools power a landscaping company's quote builder on Claude Opus 5.6. One looks up a customer by name, and one lists available crews. The third creates a quote made of garden zones, each holding its own plant list, with optional irrigation and a start date in a fixed format. The developer has time to improve one tool and wonders which.

The quote tool is the best candidate for `input_examples`, the optional array of sample inputs on a Claude API tool definition. Concrete valid inputs show Claude how to use a tool more effectively, and they are particularly useful for nested objects, optional parameters and format-sensitive inputs. The quote tool has all three traits.

A clear `description` remains the most important factor, so that comes first. Each sample added afterward must be valid against the tool's `input_schema`.